**Sign-in halts after the login server moved to a new address**

A hospitality group moved its authorization server to a new hostname, but the server's metadata still announces the old one. Since then, staff connecting a managed MCP server in Claude Desktop (a remote server the administrator added) can't get through sign-in. Ines, the identity engineer, checks the discovery documents.

Claude Desktop reads the authorization server's `issuer` from one of these paths:

```text
/.well-known/oauth-authorization-server
/.well-known/openid-configuration
```

The `issuer` must match the authorization server's URL. When it doesn't, Claude Desktop stops the sign-in. Ines updates the value so that it equals the new address.

While editing, she confirms the second requirement: the authorization endpoint must use `https`. A test endpoint on plain `http` wouldn't meet that condition.